Positive controls, meaning known binders that are run through the identical screen used for designed candidates, have to come from somewhere, and so does evidence about which target surfaces are functional. A deposited complex of the target with a natural partner or an existing binder provides both. For that reason, the guide to Anthropic's Binder Gauntlet skill asks users to put such complexes, where any are available, among the mmCIF or PDB structures they bring.